**Where do our logo and slide master go in a Claude Cowork skill?**

Those belong with the skill's assets. A Claude Cowork skill is a folder of files that teaches Claude how to do a certain type of work, and assets are the raw materials in that folder that the skill uses to produce real-looking output. Logos, brand templates, slide masters and fonts all fall into this group. If you build a skill for making presentations, for instance, its assets would be the slide master and fonts the decks are made from, while the written steps for the job live separately in the skill's instructions file, SKILL.md.